Promptfoo, the tool used for the classification evaluation in Anthropic's claude-cookbooks repository, requires node.js and npm to be installed on the system. Once those are present, there are two ways to use it: install it with npm, or run it directly with npx. The cookbook's evaluation README takes the npx route, so its commands look like this:

```
npx promptfoo@latest eval
```